**Q: Our chatbot over 300-page lease files keeps pulling the wrong passages. We use plain RAG with Claude. Did we pick the wrong architecture?**

You picked the usual one. Retrieval-augmented generation (RAG), where relevant material is retrieved first and handed to the model with the question, is how most LLM search over a document collection works. It has two known weak spots, though: a basic RAG setup might be insufficient when the documents are large, and when precise information retrieval is crucial. Lengthy leases where the exact clause matters fall under both conditions. Before discarding retrieval, look at a more advanced RAG variant such as summary indexed documents, in which Claude summarizes every document and then ranks those summaries against the query.